**Q: Ever since I made Chrome always-on in Claude Code, my context seems to fill up faster. Coincidence?**

It's an expected cost. When Chrome is enabled by default, Claude Code keeps the browser tools and their instructions loaded, and they take up context.

If the extra consumption bothers you, run `/chrome`, turn the **Enabled by default** setting off, and connect only for the sessions that need a browser. In the CLI, start those sessions with the flag:

```bash
claude --chrome
```

In the VS Code extension, type `@browser` in the prompt box when you want the browser. Because the CLI and VS Code share one setting, switching it off in either place covers both.